Starting a desktop-control project with Claude doesn't have to mean writing the call handling from nothing, although doing it yourself remains an option. A partner's integration can serve as the base. Developers who work in TypeScript or Python can also build on SDK support for `computer_toolset_20260801`, keeping in mind that it is still in beta. That support is the SDKs' computer toolset class for the computer use tool.